**Building an `AccessToken` from JWT claims**

`AccessToken` is the object that `verify_token` returns for a valid token in the Model Context Protocol (MCP) Python SDK. It can be filled from `claims`, the output of `jwt.decode`. `client_id` falls back from the `client_id` claim to `azp` to an empty string. `scopes` is the split `scope` claim, or an empty list when that claim isn't a string. `resource` is the server's URL, `MCP_SERVER_URL`, which `jwt.decode` has already checked as the audience.

```python
scope = claims.get("scope")

return AccessToken(
    token=token,
    client_id=claims.get("client_id") or claims.get("azp") or "",
    scopes=scope.split() if isinstance(scope, str) else [],
    expires_at=int(claims["exp"]),
    resource=MCP_SERVER_URL,
    subject=claims.get("sub"),
    claims=claims,
)
```